**My Claude project's capacity bar is almost full, though I'm nowhere near 2000 files or 10GB. Would switching models give me more room?**

No. The capacity bar in a classic Claude project shows the project's total content limit, and that limit stays the same whichever model you select. It is separate from the 2000-file count and the 10GB storage cap, and you may reach it before either of those, as is happening in your project.

The content limit isn't simply Claude's context window, either. On paid plans, a project can usually hold more than the context window, because Claude automatically searches larger projects. All of this describes classic projects; the new version of projects has different limits.